**The tool-use demos I've seen return fake weather strings. What do tools look like in a real app?**

I'm new to this and wondering whether I need to build a separate set of special functions just for Claude.

You don't. Hardcoded data is a stand-in that makes a demo runnable; in a real application, the tools you give Claude wrap actual functions your codebase already has. A weather tool, for example, would call a weather service instead of returning a fixed string.

With the tool runner in the Claude TypeScript SDK, a beta feature that handles the tool loop for you, each existing function gets a short tool definition: a name, a description, its own schema written in Zod (a TypeScript data validation library), and a `run` function that calls your code. The `betaZodTool()` helper builds that definition and requires Zod 3.25.0 or later.